**What does the Claude API do with a JSON schema once I send it for structured outputs? I'm asking because our organization is HIPAA-enabled.**

It compiles the schema into a grammar and caches that grammar separately from message content. This happens both for structured outputs and for tools defined with `strict: true`.

That separate cache is the part that matters for HIPAA readiness. Prompts and Claude's responses get the safeguards for protected health information (PHI), meaning individually identifiable health information, but cached schemas don't receive the same protections. The rule that follows has no exceptions: do not include PHI in a JSON schema definition. Let the schema describe the shape of the output, and send anything patient-specific in message content.